**Diagnosing write spikes after tool loops**

When cache writes in a thinking-enabled Claude API agent jump on particular turns, look at what kind of message those turns carry and which model served them. If each is a typed user message arriving after tool use, and the model is a Haiku through Claude Haiku 4.5, a Sonnet before Claude Sonnet 4.6 or an Opus before Claude Opus 4.5, the pattern matches a model that does not preserve previous-turn thinking. The blocks are stripped, later messages miss the cache, and the effect appears as a spike in `cache_creation_input_tokens`.